After years of shipping Node.js tools, Priya is listing her first Rust-based Model Context Protocol (MCP) server. She spent an afternoon hunting for the Rust counterpart of `npx` to name in `server.json`, the file that describes her server to the MCP Registry (currently in preview).

No such counterpart exists. npm has `npx`, PyPI has `uvx`, and NuGet has `dnx` (.NET 10 SDK Preview 6+), each of which is a per-invocation runner. Cargo has none: `cargo install <crate>` installs the binary once, and MCP clients execute it by name. For that reason the MCP Registry's example entry for a Cargo package deliberately leaves out `runtimeHint`:

```json
{
  "registryType": "cargo",
  "identifier": "widget-mcp",
  "version": "0.3.0",
  "transport": {
    "type": "stdio"
  }
}
```

Priya can model the entry in her `packages` array on this shape and stop searching for a runner.